The figures 86.43%, 93.21% and 94.99% form one row of the comparison table in the Claude Cookbook's contextual retrieval guide (September 13, 2024). They are Pass@5, Pass@10 and Pass@20 scores on the codebase dataset, showing how often the correct chunk landed in the top 5, 10 or 20 results. Against contextual embeddings alone (88.12%, 92.34%, 94.29%), this row is lower at k=5 and higher at k=10 and k=20. It belongs to hybrid search with contextual BM25.